**Q: I've got a Managed Agents session going from my Go app. How do I push events into it, and how do I read its events back? I looked for `Events.New` and found nothing.**

The method is named `Send`. In the beta namespace of the Anthropic Go SDK, `client.Beta.Sessions.Events.Send` sends events with POST /v1/sessions/{session_id}/events and returns `*anthropic.BetaManagedAgentsSendSessionEvents`. To read events, `client.Beta.Sessions.Events.List` sends GET on the same path and returns a paginated `*pagination.PageCursor[anthropic.BetaManagedAgentsSessionEventUnion]`.

```go
// sendParams is an anthropic.BetaSessionEventSendParams
sent, err := client.Beta.Sessions.Events.Send(ctx, sessionID, sendParams)

// listParams is an anthropic.BetaSessionEventListParams
page, err := client.Beta.Sessions.Events.List(ctx, sessionID, listParams)
```

Both take the session ID right after `ctx`.